# The Content tag in the OpenTelemetry span reference

Content is a tag used in the OpenTelemetry span reference for the Claude API, the listing of each span and its attributes. It marks the attributes that hold prompts and responses. The tag ties in with the content mode, a setting on each destination and each Anthropic SDK client: spans include model prompts and responses under Full content (`content` in the SDK), while the default Metadata only mode (`metadata_only`) covers identifiers, timing, status, token counts, and text that you choose, such as tool names.